# Worked Example: Planning a Support Assistant with Claude on Amazon Bedrock

A furniture retailer wants an assistant that answers product questions and looks up orders. The engineering lead plans the project in three stages on Amazon Bedrock, a fully managed service that puts high-performing foundation models from Anthropic and other leading AI companies behind one API.

**Stage 1: Find out whether Claude suits the job.** The team gathers typical customer questions, such as how to assemble a bookshelf or which sofas come in a given fabric. Since Anthropic's Claude models are offered in Amazon Bedrock, the engineers can experiment with them there and evaluate the answers for this particular use case.

**Stage 2: Bring in the retailer's own information.** Good answers depend on the company's catalog and assembly guides. Amazon Bedrock allows Claude models to be customized privately with a customer's data, using techniques that include Retrieval Augmented Generation (RAG) and fine-tuning. The team lists both as candidates and decides between them after reviewing the Stage 1 results.

**Stage 3: Let the assistant act.** A question like "Where is my order?" requires reaching the order system. For this the team plans an agent, because Amazon Bedrock lets developers build agents that execute tasks using enterprise systems and data sources, which here means the retailer's order database.

All three stages, evaluation, customization and agent building, are things the team can do with Amazon Bedrock.